**Can Keycloak be the authorization server for a self-hosted Claude Managed Agents deployment?**

*We already run Keycloak. Can it just accept the grants our self-hosted Managed Agents deployment signs, or do we need something else?*

Keycloak, the open-source identity and access management server, can do this job. It can accept the workload authorization grants that a self-hosted Claude Managed Agents deployment signs. The catch is that Keycloak doesn't check a grant's `typ`, `agent_id`, or `resource`. The setup replaces each missing check: a dedicated realm stands in for `resource`, a required `platform` claim stands in for `typ`, and one Keycloak user per agent stands in for `agent_id`. Because the steps make up for those three checks, skip none of them.